**Q: Our old shop-floor system has no API at all. Couldn't Claude for Manufacturing just have a bot click through the screens and copy the data out?**

That approach appears in the plugin's guidance, but with a recommendation against it. The `custom-connector` skill in Anthropic's Claude for Manufacturing plugin ranks ways of reaching a plant system on a seven-tier access ladder. Tier 6 is screen-level automation, also called RPA, in which software operates the system's user interface. The ladder names it only for completeness. It gives two kinds of reason for avoiding it. The technical one is that screen-level automation breaks on any UI change, on any session timeout, and on anything with MFA (multi-factor authentication). The contractual one is that the vendor's terms of service frequently prohibit it.